It is the morning after closing, and a corporate secretary wants to know which legal tasks can't wait and which come just behind them.

The integration-management skill in Anthropic's claude-for-legal corporate-legal plugin generates a standard Day 1 list of items that legal owns when it runs `--init`. Four are marked critical: the entity name change filing, if the acquired entity is being renamed; bank account signatory updates, with the bank notified using closing documentation; execution of key IP assignments, if any were deferred from closing; and confirmation that the D&O insurance tail policy is bound for the acquired entity's directors.

Three more carry high priority: notifying the registered agent of the ownership change, transferring domain names and social media accounts, and filing Secretary of State ownership notifications where state law requires them. In the tracker file, the Day 1 phase has a target date of the close date plus 7 days.